**I'm writing monitoring for Claude Managed Agents. How can my code tell that a session halted because it hit its spending cap?**

Check for the stop reason `budget_reached`. A session in Claude Managed Agents (beta) that was created with a `budget` has a running list cost, meaning its consumption priced at public list rates. When that total reaches `max_list_cost`, three things follow: the session issues no new model requests, it pauses, and it goes idle with `budget_reached` as the stop reason. Your monitor should look at both pieces, the idle state and that reason, to identify a session stopped by its cap. Expect the final list cost to sometimes sit a fraction above the cap, because the model request that crosses it completes first.